**Pre-launch checklist for a GitHub code-review agent on Claude Managed Agents**

Work through these items before the first real session runs.

1. **Platform.** Confirm that the deployment uses the Claude API, Claude Platform on AWS, or Claude Models on Google Cloud (Anthropic managed). Managed Agents has beta status on all three, and its beta header is `managed-agents-2026-04-01`.

2. **Model.** Check the agent's `model` value against those that support GitHub access. Newer IDs are `claude-fable-5-2`, `claude-mythos-5-2`, `claude-fable-5-1`, `claude-mythos-5-1`, `claude-fable-5`, `claude-mythos-5`, `claude-mythos-preview`, `claude-opus-5-6`, `claude-opus-5-5`, `claude-opus-5`, `claude-sonnet-5-6`, `claude-sonnet-5-5`, `claude-sonnet-5` and `claude-haiku-5-5`. The 4.x IDs are `claude-haiku-4-5-20251001`, `claude-opus-4-8`, `claude-opus-4-7`, `claude-opus-4-6`, `claude-sonnet-4-6` and `claude-opus-4-5-20251101`.

3. **Tools.** A reviewer can hold built-in tools and GitHub MCP tools together. The built-in set is `agent_toolset_20260401`, and an `mcp_toolset` entry refers to the MCP server that the agent declares under the name `github`. To keep the agent from using the web tools, disable them in `configs`, as in this Python fragment:

```python
tools=[
    {
        "type": "agent_toolset_20260401",
        "configs": [
            {"name": "web_search", "enabled": False},
            {"name": "web_fetch", "enabled": False},
        ],
    },
    {"type": "mcp_toolset", "mcp_server_name": "github"},
],
```

4. **Transcripts.** Each session is a stateful resource. Its transcript stays in place until you delete it, and mounting a GitHub repository does not change that.

5. **Data retention.** Managed Agents is not eligible for zero data retention (ZDR). The only exception covers self-hosted Managed Agents under Legacy ZDR.